A `Cd` allow rule changes how Claude Code's `/cd` command, which moves the session to another directory, decides on a target. Adding even one switches `/cd` to allowlist mode: the resolved target directory must match one of your allow rules, or `/cd` refuses. With no `Cd` rules configured, the command keeps its default behavior and prompts you to trust an unfamiliar directory.

```json
{
  "permissions": {
    "allow": ["Cd(~/code/**)"]
  }
}
```